**Open, defer the close, upload: sending a local file from Go**

An inventory export sitting on disk can go to Claude Platform straight from its file handle, ready for mounting in a Claude Managed Agents session. The order in the Anthropic Go SDK is `os.Open`, an error check, `defer` on `Close`, and then the upload with a second error check. The handle is placed in the `File` field of `anthropic.BetaFileUploadParams`, which the beta method `client.Beta.Files.Upload` receives.

```go
inventory, err := os.Open("inventory.csv")
if err != nil {
    panic(err)
}
defer inventory.Close()

file, err := client.Beta.Files.Upload(ctx, anthropic.BetaFileUploadParams{File: inventory})
if err != nil {
    panic(err)
}
fmt.Println(file.ID)
```